**`initial_events`, `resources`, `vault_ids` and `metadata` on a deployment**

`initial_events`, `resources`, `vault_ids` and `metadata` are read-only attributes of each Claude Managed Agents deployment in the Anthropic Terraform provider's `anthropic_beta_deployments` data source. `initial_events` lists events sent to each session immediately after creation. `resources` lists what is attached to sessions created from the deployment and echoes the input minus write-only credentials. `vault_ids` identifies the vaults supplying stored credentials for those sessions. `metadata` holds arbitrary key-value pairs, up to 16.

```hcl
data "anthropic_beta_deployments" "all" {}

output "vaults" {
  value = { for d in data.anthropic_beta_deployments.all.items : d.id => d.vault_ids }
}
```